**I run a research agent that works for hours, and its toughest jobs push Claude Opus 5.6 to the limit. Is there anything above Opus, and what would it cost me?**

There is: Claude Fable 5.2, model ID `claude-fable-5-2`. It is the step up from Claude Opus 5.6 on the Claude API, meant for the hardest long-running agentic and research tasks. Its price is 2x Claude Opus 5.6 pricing, so route the toughest jobs to it and leave the rest on `claude-opus-5-6`, the recommended default for most work.

Like Opus 5.6, Claude Fable 5.2 requires 30-day data retention unless your organization qualifies to use it with zero data retention (ZDR). A configuration that doesn't meet the model's retention requirements gets a 400 error.